**Q: We'd like a little text chat beside the video, with direct messages too. What does that look like in the Zoom Video SDK for Web?**

According to the Video SDK for Web reference in the partner-built Zoom plugin, chat starts from `client.getChatClient()`, and the `chat-on` event signals that chat is ready. `chatClient.send(text)` sends to everyone, while `chatClient.sendToUser(userId, text)` sends a private message to one user. Incoming messages arrive through `chat-on-message`, whose payload carries `message`, `sender` and `timestamp`.

```javascript
const chatClient = client.getChatClient();

chatClient.on('chat-on', () => {
  console.log('Chat is ready');
});

await chatClient.send('Hello, everyone!');
await chatClient.sendToUser(userId, 'Private message');

chatClient.on('chat-on-message', (payload) => {
  const { message, sender, timestamp } = payload;
  console.log(`${sender.name}: ${message}`);
});
```